**Worked example: one Claude Desktop template export for a mixed fleet**

Priya manages both Windows PCs and Macs. Some of them use Anthropic's models through claude.ai, and others use her company's own inference provider. She prefers to enter values in her management console and profile editor, so she skips building a configuration in the app. What she needs is a configuration template: a list of the settings that her device management tools can set for Claude Desktop, with no values in it.

On her Mac she opens the menu bar, chooses **Help → Troubleshooting → Enable Developer Mode**, and then **Developer → Export Configuration Template…**. (On Windows or Linux she would start from the application menu ☰ in the top-left of the sign-in screen.) The window opens with all checkboxes selected, so her job is to clear anything unneeded.

Under **Settings to include** she leaves both boxes selected. **Standard Claude Desktop** serves the claude.ai devices, and **Third-party inference** serves the devices on the company's provider.

Under **Format** she also keeps both choices. On its own, **Group Policy template (ADMX)** would save `Claude-ADMX.zip`, and **Profile Manifest (.plist)** would save `com.anthropic.claudefordesktop.plist`. Together they produce one archive. She exports, picks a location, and gets `Claude-Configuration-Templates.zip` with three files:

```
Claude.admx
en-US/Claude.adml
com.anthropic.claudefordesktop.plist
```

When she browses the settings later, each one is listed by display name. To match a display name to its configuration key, she reads the help text in the ADMX template. The help text also warns her when a setting works in one mode only, or when setting it would open Claude Desktop in third-party mode.